Moving Messages API code that sets `fallbacks` over to Amazon Bedrock's `bedrock-mantle` endpoint calls for a change, because that parameter requests server-side fallback and the endpoint doesn't provide it. Fallback behavior is still achievable with Claude in Amazon Bedrock. The application implements it on its own side, following the client-side fallback pattern.